**`effort` on the agent stops at a `model` override**

`effort`, the level stored in an agent's `model` object in Claude Managed Agents, does not reach a session that supplies its own `model` override. The override replaces the agent's `model` object in full. Take an agent saved with `{"id": "claude-opus-5-6", "effort": "high"}` and a session created with this override:

```json
{"id": "claude-opus-5-5"}
```

That session runs at the default effort level of `claude-opus-5-5`, since the override names no level.